**Briefing: retirement of the earlier version of Claude Security**

A Claude changelog entry dated November 23, 2026, marked "Deprecated" and aimed at Enterprise accounts, announced that Anthropic has retired the earlier version of Claude Security. Users can no longer open that version, and they can no longer start scans in it.

The replacement is the latest version of Claude Security. At the date of the entry it was in public beta, and it scans repositories as code changes.

Most projects belonging to Claude Enterprise organizations had already moved to the latest version automatically. The move was not complete, however. Some projects were left out, and projects that a customer had archived are among them. Archived projects are only one group of those left out, so a project that was never archived may also be missing. A customer whose project hasn't moved is told to contact their account team.

Visibility also changes for moved projects. Members who hold the "View all projects" permission can now see moved projects that were private in the earlier version. An organization that kept some projects private should expect those members to see them in the latest version.

In short, as of November 23, 2026:

- The earlier version is closed to both viewing and scanning.
- The latest version, in public beta, holds most Enterprise projects.
- The account team is the contact for any project that hasn't moved.